Keeping Claude responsive through a tool that runs for minutes takes a declaration and a reply on the Messages API. The declaration goes in the request's `tools`, where you add the wait tool. The reply answers the slow call right away with a `tool_result` block that has `status` set to `"running"`, and the real outcome follows in a later message. Together they make up async tools. Confirm your model first, because support is limited to certain models and differs by platform: the Claude API lists 14 of them, and Microsoft Foundry (hosted on Azure) lists seven.